**Troubleshooting: a request to the Skills Over MCP Working Group is out of scope**

The Skills Over MCP Working Group maintains the Skills extension of the Model Context Protocol (MCP), which concerns agent skills, meaning rich, structured instructions for agent workflows. Two kinds of request run into the limits of its charter.

**Symptom 1.** A server author wants the group to oblige every MCP client to handle skills in one particular way.

*Cause.* Client implementation mandates are out of scope. The group is able to document patterns for clients, but it cannot require specific client behavior.

*What to do.* Recast the request as something the group does produce. Its scope covers documentation, in the form of specification sections and guidance on skill authoring, discovery, and consumption. It also covers reference implementations: SDK components and reference servers that demonstrate patterns for discovering and consuming skills. A pattern that is written up in guidance or shown in a reference server is available to client developers without being imposed on them.

**Symptom 2.** A contributor asks the group to approve a change to the MCP registry schema so that skills can be described there.

*Cause.* The group does not own that schema. Registry schema decisions belong to the Registry WG.

*What to do.* State the need as a requirement. Contributing requirements to the Registry WG is the role that the Skills Over MCP Working Group has on schema matters, and the decision itself stays with the schema's owner.